The `investigation-summary` skill in the Employment Counsel plugin (`employment-legal`) of Anthropic's claude-for-legal repository drafts its HR, leadership and outside counsel summaries from a privileged investigation memo. Its instructions also cover a matter for which that memo has not been written: "If no memo exists yet, offer to draft the memo first." In that case Claude is told to make the offer before producing a summary.